**What does "Failed to load session" mean?**

*I clicked into a session in the Claude Desktop Code tab and all I got was `Failed to load session`. Why would that happen?*

There are three likely causes for that message in the Code tab. The folder selected for the session may no longer exist. The Git repository may require Git LFS when it isn't installed on your machine. Or file permissions may be blocking access.

Try choosing a different folder, or restart the app. If Desktop tells you "Git LFS is required by this repository but is not installed," get it from git-lfs.com, run `git lfs install`, and restart the app.